Whether an intake can continue while conflicts are still being checked depends on the practice profile, the `CLAUDE.md` file of Anthropic's claude-for-legal litigation-legal plugin. Only if its Conflicts clearance settings declare parallel intake acceptable may a `not-run` check be marked pending, with the person running it, the expected return date and the entities under review all recorded. The user can instead pause and come back with `status: cleared` or a rationale-backed `status: waived`. The `/matter-intake` skill calls the pause Path 1 and the pending route Path 2.